**Q: First time trying this! How do I write a customer-billed message call in the Anthropic Python SDK, and is it free while I use a test customer?**

It isn't free: a test customer, which is a second Claude organization of your own, pays real money for these requests like any other customer. Claude Platform's Linked billing is in beta, so call `client.beta.messages.create` as your operator service account, and pass the beta name, the customer's user profile ID, and a `billing_policy`:

```python
client = anthropic.Anthropic()

message = client.beta.messages.create(
    model="claude-opus-5-6",
    max_tokens=1024,
    messages=[{"role": "user", "content": "Hello, Claude"}],
    betas=["user-profiles-billing-2026-10-01"],
    user_profile_id="uprof_01HV9Z",
    billing_policy={"type": "billing_policy", "bill_to": "user_profile"},
)
```

Replace `uprof_01HV9Z` with the profile that holds your customer's connection. Naming another linked customer's profile bills their organization without an error.